**Q: How do I make Claude Code always start on Sonnet 5, with more effort than it normally uses?**

Two keys in `settings.json` handle this. In your personal `~/.claude/settings.json`, which applies to every project you open, write:

```json
{
  "model": "claude-sonnet-5",
  "modelSettings": {
    "claude-sonnet-5": { "effortLevel": "xhigh" }
  }
}
```

The `model` key starts every Claude Code session on Sonnet 5. The `modelSettings` key holds settings under a model's name, and here it sets `effortLevel` for `claude-sonnet-5`. Sonnet 5's default effort level is `high`, so `xhigh` runs it above that default. If you only want a different effort level for one session, use the `--effort` flag instead of editing the file.